A front-end developer is adding a picker widget to a chat tool and notices that the sample she copied loads a library from a CDN at a fixed version. She wants to know which version the plugin's examples rely on and where else that number appears.

The examples come from the mcp-server-dev plugin in Anthropic's claude-plugins-official repository. Its `build-mcp-app` skill adds interactive UI widgets, such as forms, pickers and confirm dialogs, rendered inline in chat. The plugin pins the package as `@modelcontextprotocol/ext-apps@1.2.2`, a CDN pin. The number is stated in `build-mcp-app/SKILL.md` and in `build-mcp-app/references/widget-templates.md`, and the version table marks the row "(4×)". The pin was last verified in 2026-03. To compare it with the latest release, the plugin's `versions.md` uses:

```bash
npm view @modelcontextprotocol/ext-apps version
```